**The `inline_agents` setting**

`inline_agents` turns inline agents on or off in Claude Managed Agents (beta). Inline agents are unsaved agents defined when work is handed out. The setting appears under both `subagents` and `workflows` in a `multiagent_20261001` block (not available on Amazon Bedrock), and it is on by default in each. Set it to `{"type": "disabled"}` in either place, or both, to allow only the agents that you list:

```json
"subagents": {
  "type": "enabled",
  "inline_agents": { "type": "disabled" },
  "predefined_agents": ["agent_01J8XkN5uT3vHpLqRfWdY2"]
}
```